# Architecture sketch: a threaded research assistant with fallback

The assistant keeps conversations in message threads on the Claude API, calls server tools and an MCP server, and has one custom tool that makes its own model call. We want server-side fallback, a beta (`server-side-fallback-2026-07-01`) in which another model answers after a safety classifier's refusal. Each component is affected differently.

**Thread manager.** It decides at thread creation whether to use `fallbacks`, because the field belongs on every request of a thread or on none. It also allows for two thread behaviors: a turn that a fallback model wrote isn't stored, and the API might skip a fallback model.

**Request builder.** It writes `fallbacks` into each `beta/messages/create` call. Sending only the header does nothing.

**Hosted tools.** Server tools, the MCP connector, and the advisor tool need no extra work. They carry over, and the fallback model can call them. Images are the gap: once a fallback model takes over, images from MCP tools are left out and no error signals it.

**Custom tool.** The outer request's `fallbacks` doesn't reach the model call inside this tool. That call is a separate request, and it falls back only if it has its own `fallbacks` field.

**Context management.** Compaction and context editing carry over. A declined summary is the exception and doesn't fall back.

**Agent loop.** The tool runner works with `fallbacks` when it isn't streaming. A stream can fail after a fallback, so this design uses the non-streaming mode.

**Continuity.** The fallback model starts without the first model's prompt cache, since caches are tied to one model. It also answers without any preserved thinking blocks that it can't read.